The journal in Claude's Python orchestration mode example is a local JSON file, and each subagent run in the fan-out passes through it:

```python
return journaled(prompt, lambda: run_subagent(model, prompt))
```

A production harness typically keeps the journaling pattern and replaces the file. The new store has two requirements: it survives process restarts, and it stays safe when concurrent writers on different machines use it. That replacement is what durable journaling means for a harness running real workloads.